Twenty is the ceiling to plan around when deciding how many third-party logins and API keys to group together for one end user in Claude Managed Agents, a beta feature. A user's Slack OAuth token, Linear bearer token and Notion API key would take three of those places, each stored as its own credential. The container that this 20-credential maximum applies to is the vault.